Claude Platform on AWS is a route to Claude through AWS that Anthropic operates. Claude Managed Agents, Anthropic's managed agent infrastructure, is available on it. Messages and Token Counting requests on this platform can be as large as 32 MB, with the platform's documentation giving the current value. Its responses include an AWS request ID in the `x-amzn-requestid` header, which is sent alongside the standard `request-id` header and does not replace it.